**I assumed a new custom connector in Claude Tag stays switched off until I assign it somewhere. Is that right?**

Only in one of two cases. When you add a custom connector from the **Claude's connectors** tab (under **Organization settings > Claude Tag > Claude's access**), its starting state depends on the host.

If the host isn't on the **Claude's connectors** tab yet, the connector is on in every workspace and channel the moment you save it. If the host already appears under **Custom hosts**, the new credential starts off everywhere, and it stays that way until you choose where it applies. Your assumption therefore holds for an added credential on a known host, but not for a brand-new host.